A genealogy research assistant rewrites earlier turns of its long conversations, and its developer is looking at the thinking block-binding controls (`thinking.block_binding` with `input_transformations`). A manager asks for a yes or no: do they work on Claude Models on Google Cloud (Anthropic managed)?

The honest answer is "unconfirmed", meaning not verified either way. The controls are in beta on the first-party Claude API, but this platform lists them as an exception, and that status can't be borrowed from the Claude API or from Vertex AI.

Any unconfirmed feature on this platform is handled the same way:

1. Look for the feature's documentation page.
2. If there is no page, or the page doesn't name this platform, the feature stays unconfirmed and should be reported as such.
3. Test it before relying on it.

The developer schedules the test ahead of the build.